# Before and After: Tightening a Release-Notes Agent's Memory Setup (Python SDK)

A team uses Claude Managed Agents to draft release notes and keeps its writing rules in a memory store (public beta), a set of text files that persists across sessions. The rules were seeded once, before any session ran:

```python
client.beta.memory_stores.memories.create(
    store.id,
    path="/release_style.md",
    content="Lead with user-visible changes. Use past tense.",
)
```

Seeding is optional, and the store ID goes first as a positional argument. Repeating the call would not refresh the file: an occupied path yields `409` `memory_path_conflict_error` with a `conflicting_memory_id`.

## Before

```python
resources=[{"type": "memory_store", "memory_store_id": store.id}]
```

The entry is valid, but it leaves `access` at its default of `"read_write"`, so the agent is free to edit or delete the style rules. The team had also pasted the mount path into its own prompt by hand.

## After

```python
session = client.beta.sessions.create(
    agent=agent.id,
    environment_id=environment.id,
    resources=[
        {
            "type": "memory_store",
            "memory_store_id": store.id,
            "access": "read_only",
            "instructions": "Style rules for release notes. Read before drafting.",
        }
    ],
)
```

**Access.** On a cloud sandbox, `"read_only"` makes the mount read-only at the filesystem level. A self-hosted sandbox relies on the worker's `write` and `edit` tools and on the upload path instead, which leaves `bash` able to change the local copy.

**Prompt.** The hand-written path is gone, because the platform injects each mount's name, path, access level and `instructions` into the system prompt.

**Guidance.** Advice for this particular session moved to `instructions`, an optional field capped at 4,096 characters. It adds to the store's `name` and `description`, which stay with the store across sessions.